Claude Code functions as an MCP (Model Context Protocol) client, connecting to MCP servers that extend its capabilities. Anthropic's November 2025 CLAUDE.md guide names three ways to configure those servers: project settings, global configuration, or checked-in `.mcp.json` files. When tools don't appear as expected, the `--mcp-debug` flag helps troubleshoot connection issues.